Prompt-level tool guidance tells Claude Sonnet 5 when a tool should be used and how to use it properly. Developers on the Claude API can add this kind of instruction in any scenario where they want more tool use than they are getting. Web search is a typical case: if Claude Sonnet 5 leaves the application's web search tools idle, the prompt should lay out clearly why searching matters for the task and how the model should go about it.